**log-client-emails**

log-client-emails is a skill of the itinovo CRM plugin in the Claude marketplace. It records in an itinovo booking the emails exchanged with that booking's client in Outlook, Gmail or another mailbox. The emails are found with that mailbox's own connector, and the aim is for the booking's Communications tab to hold the whole history. itinovo is a CRM for travel agencies, tour operators and DMCs.